If a TypeScript client for Claude Managed Agents (beta) quits the moment it starts, check the order of operations. The reference custom tool loop reads the session history first and exits immediately when the last turn there is finished, so the `user.message` has to go out before the loop begins. A terminated session also ends it, detected with `(await sessions.retrieve(session.id)).status === "terminated"` on the client's `beta.sessions` resource. A turn that finishes while streaming ends it too. Finished turns, replayed or live, are recorded in the boolean `done`, and on exit every task still running is aborted with `task.abort()`.